A warehouse manager gets an email from the finance team asking for the records of goods that arrived last spring. He cannot see why a review of supplier payments needs his paperwork, or which other documents it will be set beside.

The check behind the request is the three-way match. As set out in the `sox-testing` skill of the finance plugin in Anthropic's knowledge-work-plugins repository, the three documents in the match are the purchase order (PO), the receipt and the invoice. His records supply the receipt.

"Confirm three-way match (PO, receipt, invoice)" is the second of five steps in the skill's Procure to Pay template, which Claude is told to provide when the SOX control area under test is `procure-to-pay` or `p2p`. The skill assists with SOX compliance workflows and does not provide audit or legal advice.